**If I pass credentials in code with the Anthropic Python SDK, can an environment variable override them?**

Constructor arguments are the top tier of five, so they win. Next come `ANTHROPIC_API_KEY` / `ANTHROPIC_AUTH_TOKEN`, then an explicit `ANTHROPIC_PROFILE`, the Workload Identity Federation environment variables, and finally the implicit active profile. The SDK uses the first source that yields a credential. This client federates even when an API key is set in the environment:

```python
from anthropic import Anthropic, WorkloadIdentityCredentials, IdentityTokenFile

client = Anthropic(
    credentials=WorkloadIdentityCredentials(
        identity_token_provider=IdentityTokenFile(
            "/var/run/secrets/anthropic.com/token"
        ),
        federation_rule_id="fdrl_...",
        organization_id="00000000-0000-0000-0000-000000000000",
        service_account_id="svac_...",
        workspace_id="wrkspc_...",
    ),
)
```

A client built with no arguments would pick that key over any profile or federation variables.